**Worked example: a launch week with the Antwork plugin for Claude**

Suppose a small candle shop is about to release a new scent and wants a week of social posts about it. The owner finds Antwork in the Claude marketplace at claude.com/marketplace/plugins/antwork, where the listing says the plugin can plan, draft, schedule and publish across 14 networks from chat.

**Getting connected.** The owner has no API key, and the listing says none is required. Sign-in uses OAuth, and Antwork offers a free plan. The plugin's Antwork MCP (Model Context Protocol) connector connects to api.antwork.io.

**Finding angles.** First the owner asks for hooks for the new scent. This request fits the `antwork-ideas` skill, whose purpose is to offer ideas, hooks or angles based on what has actually worked for the account in question, as opposed to generic brainstorming.

**Building the sequence.** Next comes a request for posts that lead up to release day. The `antwork-campaign` skill is written for this case. It runs a multi-post campaign or launch week through Antwork, spreading a sequence of posts over days so that they build toward a goal. A product launch is one such goal, and events, sales and announcements are others.

**Reusing one piece.** The owner also has a single long write-up about the scent and wants versions for several platforms. Repurposing one piece across platforms is among the multi-step workflows named for the `antwork` skill, the router of the Antwork social-media toolkit. Content calendars and campaigns are other examples of the workflows that the router is meant for, all run through the MCP connector.